"A few hours of a lawyer's time at the right moment is usually cheaper than the mistake." That line closes the explanation given to non-lawyers who set up Anthropic's product-legal plugin. The explanation separates the plugin's strengths (research, organization, structure) from licensed legal judgment on a user's particular situation, something it says no tool can supply. It is how the `cold-start-interview` skill in the anthropics/claude-for-legal repository accounts for its non-lawyer mode.